**Troubleshooting: missing or leftover permissions with Claude Platform on AWS managed policies**

These entries cover AWS IAM principals that use the managed policies for Claude Platform on AWS.

**Symptom: a role with `AnthropicInferenceAccess` sends messages but cannot upload a file or create an agent.**
That is the policy's intended boundary. It excludes file creation and deletion, and it excludes management of skills, user profiles, encryption keys, and telemetry destinations. Workspace mutation is also left out, as is every Claude Managed Agents write action: create, update, archive, delete, process, and rotate. For inference together with all Managed Agents actions, attach `AnthropicLimitedAccess`. It extends the inference policy with actions for agents, sessions, environments, vaults, memory stores, webhooks, and self-hosted environment work, plus conditional `AssumeConsole`. For file uploads, grant `CreateFile` in a custom policy.

**Symptom: `CreateInference` is denied, yet the role still runs models.**
Look at batches. `CreateInference` authorizes `POST /v1/messages`, while `CreateBatchInference` authorizes `POST /v1/messages/batches`. The two are independent, so a deny on one leaves the other working. Stopping all model calls takes a deny on both:

```json
{
  "Effect": "Deny",
  "Action": [
    "aws-external-anthropic:CreateInference",
    "aws-external-anthropic:CreateBatchInference"
  ],
  "Resource": "*"
}
```

**Symptom: a principal cannot open the Claude Console.**
Opening the console depends on `AssumeConsole`. The `aws-external-anthropic:*` grant in `AnthropicFullAccess` includes it. `AnthropicLimitedAccess` allows it only when a condition is met, and the AWS Managed Policy Reference entry for that policy is the place to check the condition. A custom policy can grant `aws-external-anthropic:AssumeConsole` directly.